**Q: I've heard everyone should switch to adaptive thinking and effort. We run Claude Opus 4.5 and Claude Haiku 4.5, so can we just flip those over?**

Not while staying on those two models. Neither Claude Opus 4.5 nor Claude Haiku 4.5 supports adaptive thinking. Both support extended thinking, where you use thinking type `"enabled"` and set a fixed budget with `budget_tokens`. They differ on effort. Claude Opus 4.5 supports effort together with the thinking budget, so the two can be combined. Claude Haiku 4.5 has no effort support at all. To use adaptive thinking on Claude Platform you need a model that has it, such as Claude Opus 4.6 or Claude Sonnet 4.6, both of which also support effort.